# How to find the right log file for Claude Desktop on 3P

Claude Desktop on third-party (3P) has its own application-data and log directories, separate from those of standard Claude Desktop. A few locations in the user's home directory fall outside them and are shared with standard Claude Desktop.

**Step 1. Go to the directory for the platform.**

| Platform | Application data | Logs |
| - | - | - |
| macOS | `~/Library/Application Support/Claude-3p/` | `~/Library/Logs/Claude-3p/` |
| Windows | `%LOCALAPPDATA%\Claude-3p\` | under the application-data directory |
| Linux | `~/.config/Claude-3p/` | under the application-data directory |

Only macOS keeps logs in a separate tree. On Windows devices that use the MSIX installer, a user's data can also be under `%LOCALAPPDATA%\Packages\Claude_pzs8sxrjxfjjc\LocalCache\`.

**Step 2. Match the problem to a file.**

- For application events or configuration validation, open `main.log`.
- For SSH connections, open `ssh.log`.
- For sandbox VM activity, open `cowork_vm_node.log`.
- For renderer events, open `claude.ai-web.log`.
- For MCP (Model Context Protocol) connections, open `mcp.log` or `mcp-server-<name>.log`.

On macOS, for example, this command shows recent SSH connection events:

```bash
tail ~/Library/Logs/Claude-3p/ssh.log
```

**Step 3. Remember which machines are involved.** The app keeps conversations, settings, and credentials on the user's device. SSH remote sessions involve a second machine: the remote host also stores the conversations of those sessions and, for most credential kinds, receives the user's inference credential. What happens to data at the inference endpoint depends on the provider.